**Worked example: four phrases and assertion flattening**

Anthropic's clinical-note-extract skill (healthcare plugin, repository anthropics/healthcare) lists assertion flattening as failure mode 5 in its `failure-modes.md` catalog. An assertion is the status that a note gives a finding. The skill records it on three independent axes: `presence` (present/absent/possible), `temporality` (current/historical/hypothetical) and `experiencer` (patient/family_member/other).

The catalog gives four phrases and the flattened result of each.

1. "Watch for nausea" is extracted as nausea-present, although the mention is hypothetical.
2. "No chest pain" is extracted as chest-pain-present, although the mention is negated.
3. "Mother had breast cancer" is extracted as the patient having breast cancer, although the person affected is a family member.
4. "Started on lisinopril for hypertension" is extracted as hypertension caused by lisinopril.

Rule 6, classify assertion, is the rule that prevents these errors.

The catalog calls this a labeling problem, not a detection problem. Its account is that the model usually finds the negated or hypothetical mention and then reports it under the wrong polarity. In the second phrase, chest pain was located correctly and only its label was wrong. A fixed assertion taxonomy, defined in `assertion-classes.md`, forces the distinction.

Labeling a mention is where the skill stops. Suppose one note says "No chest pain" and a different note for the same patient reports chest pain. The skill does not decide between them, because two notes that disagree about a value are reconciled by the caller. Reasoning over the extracted values, including causality, temporality across notes and eligibility logic, is the job of a downstream skill.